**Q: I'm new to the TRES Finance plugin for Claude Code. What does its report creation skill actually do for me?**

The TRES Finance plugin is a blockchain accounting plugin for Claude Code, kept in the anthropics/claude-plugins-community repository. Its `tres-report-create` skill generates any TRES Finance report from start to finish. It works through the `tres-mcp` MCP server, sending GraphQL queries to the TRES backend that the skill calls the BFF.

The skill has Claude pick the report, trigger the export, verify that a report row was really created, poll until the status is `DONE`, and return the presigned download `link`. Downloading and analyzing the file afterwards is optional.